"Software License Agreement: Claude Managed Agents Server" is the title of the agreement under which the server software of self-hosted Claude Managed Agents is licensed. Anthropic publishes it at https://www.anthropic.com/legal/self-hosted-managed-agents-license. The server it refers to is the component you run on your own infrastructure, which serves the Managed Agents API, runs the agent loop, and stores agents, sessions, and each session's history.